**Isn't "Organization Admin" the role for CMEK no matter which Claude product we bought?**

No. Organization Admin is the requirement on Claude Platform only. The role needed to set up customer-managed encryption keys (CMEK) with Google Cloud KMS changes with the product:

| Product | Role needed |
|---|---|
| Claude Platform | Organization Admin |
| Claude Enterprise | Owner or Primary Owner |
| Claude Models on Google Cloud (Anthropic managed) | `roles/claude.admin` IAM role |

On Claude Models on Google Cloud (Anthropic managed), `roles/claude.admin` takes the place of Organization Admin. These roles are separate from the permission to create the key in Cloud KMS, which calls for `roles/cloudkms.admin` or equivalent.